`workflow_run.phase_started` and `workflow_run.phase_ended` share two fields in Claude Managed Agents (beta): `workflow_run_id`, naming the dynamic workflow run, and `workflow_run_phase_id`, naming the phase (a stage of the workflow). The ended event has a third field, `phase_started_id`, which ties that ending to the start it closes. Phases run one at a time in list order today, but the API doesn't promise this, so starts and ends should be matched with that field and not by position.